Which models can advise Claude Mythos 5.2? When Claude Mythos 5.2 is the executor in a setup that uses the advisor tool (beta), its advisor has to be either Claude Mythos 5.2 itself or Claude Fable 5.2. A team upgrading an executor from Claude Mythos 5 should therefore look at the advisor too, and set the advisor's `model` to `claude-fable-5-2` or `claude-mythos-5-2`.